An online retailer has a scheduled script that fetches a fresh OAuth token for its inventory MCP server and hands it to a restocking agent on Claude Managed Agents. When the script fails overnight, the agent loses its tools.

With workload authorization grants (WAG), in beta on the Claude API and available by request, Anthropic obtains the tokens. The developer adds a `wag` credential to a vault once and registers the returned issuer URL with the server's authorization server.

From then on, when a session calls the MCP server, Anthropic signs a grant: a short-lived JSON Web Token (JWT) naming the agent and the retailer's organization. Anthropic presents the grant to the authorization server, gets an access token back, and uses that token for the MCP call. The script can be retired, provided that the inventory server supports WAG.